The Microsoft 365 admin center is where admins can install Anthropic's Claude add-ins for Microsoft 365. According to Anthropic's December 16, 2026 announcement, it holds two listings. One covers Claude for Excel, PowerPoint, and Word together, and a separate one covers Claude for Outlook. Anthropic directs organizations that want help planning a rollout to its sales team.